# Decision guide: limiting "Allow for all tasks" for plugin MCP servers in Claude Desktop on 3P

In the Claude tab, the approval prompt for a remote MCP server's tool can offer **Allow for all tasks**. This is so for any plugin, including one the organization didn't provide. After a user clicks it, Claude uses the tool without asking in later sessions and conversations in **Manual**, while in **Auto** the safety classifier still reviews each call. The approval is stored on the device and covers that tool of that plugin's server at that address. Administrator settings take precedence over it.

| Your goal | Setting | Effect |
| - | - | - |
| Override the approval for one tool | `"ask"` or `"blocked"` on the tool | Claude doesn't use the approval |
| Turn off kept approvals | `mcpPersistentAlwaysAllowEnabled` set to `false` | The option leaves the prompt, and saved approvals aren't used |
| Turn them off for tools the server doesn't mark as read-only | `mcpWriteToolsAlwaysAllowEnabled` set to `false` | Same effect for those tools, but scheduled runs still use saved approvals |
| Keep them out of scheduled runs | `mcpScheduledTaskApprovalLifetimeDays` set to any value | Scheduled runs don't use these approvals |

The third and fourth rows can be combined when non-read-only tools should lose their saved approvals in scheduled runs as well. While `mcpScheduledTaskApprovalLifetimeDays` is unset, an approval extends to scheduled runs with nobody at the computer, and the prompt tells the user so.

None of these settings deletes anything. Each saved approval comes back into use when you lift the setting. Removal is done by users, under **Plugins** on the plugin's page.